Drawing a picture or sketching a model calls for open space, while an answer written in full sentences calls for lines. The `k12-lesson-plan-creation` skill in anthropics/k12-teacher-skills handles the first with `ruled: false` and the second, at any grade, with `ruled: true`, both set on an `answer_box` block in `lesson.json`. Without the setting, boxes for K-5 come with handwriting lines, and math is the exception, staying open by default.

```json
{"type": "answer_box", "ruled": false}
```